**Q: Is the batch tool trick worth adding to my Claude workflow, or is it only good for demos?**

It depends on the shape of your work. A batch tool, meaning a tool you define that invokes several other tools in one call, is particularly useful when a workflow has multiple independent operations that can be executed simultaneously. Adding 50 days and 100 days to the same date is a simple case, since neither result depends on the other.

In workflows like that, the Claude Academy course "Claude with Amazon Bedrock" says the pattern can significantly improve the efficiency of tool calling. The course describes it as "tricking" Claude into grouping calls, which helps because some versions of Claude often make independent calls sequentially. Calls that depend on each other aren't candidates for parallelizing.